**I assumed the project tags endpoints were generally available to any organization with an Admin API key. Is that right?**

No. The Admin API for project tags, which includes Get Project Tags (`GET /v1/organizations/apps/projects/{claude_project_id}/tags`), is a beta feature, and the beta is for eligible Claude Enterprise organizations. Having an Admin API key isn't enough by itself: the organization must have access to project tags.

You can see the effect in the responses. A request from an organization without access to project tags gets a `404`. Every call must also carry the beta header `anthropic-beta: ce-project-tags-2026-10-09`, and leaving it out produces the same `404`.